`doc_id` is the parameter that the "format" prompt expects in the example MCP (Model Context Protocol) server from the Claude Academy course on Claude with Google Cloud's Vertex AI. The Python client provides its value in the arguments dictionary passed to `get_prompt`. In `mcp_server.py`, the code defining the prompt interpolates that value between `document_id` tags.

```python
result = await self.session().get_prompt("format", {"doc_id": doc_id})
```